The Compliance API has to be switched on for an organization before its Activity Feed can act as an audit trail for the Claude Files API. The feed records uploads, content downloads and deletions only while the Compliance API is active. Operations performed during a period when it was off are never recorded, and there is no way to recover those records afterward.